**Q: I added an MCP server with `claude mcp add-json` and it ended up tied to one project. How do I put it in my user config instead?**

Add `--scope user` to the command. Claude Code's `claude mcp add-json`, which creates an MCP server entry from a JSON configuration, writes to the project-specific configuration when you leave the flag off. With the flag, the server goes into your user configuration:

```bash
claude mcp add-json weather-api '{"type":"http","url":"https://api.weather.com/mcp","headers":{"Authorization":"Bearer token"}}' --scope user
```

Check it with `claude mcp get weather-api`. Scope also matters if the server has a `headersHelper` command for generating headers: at user scope, from v2.1.238 on, it runs in your configuration directory, `~/.claude` unless you set `CLAUDE_CONFIG_DIR`.